# Briefing: the `pdf` skill in anthropics/skills

Skills are folders of instructions, scripts and resources that Claude loads dynamically for specialized tasks. Anthropic's GitHub repository anthropics/skills includes one named `pdf`, defined in `skills/pdf/SKILL.md`.

**When it applies.** The skill's description says to use it whenever a user wants to do anything with PDF files, and specifically when the user mentions a .pdf file or asks for one to be produced. It lists these tasks: reading or extracting text and tables, combining or merging PDFs, splitting them apart, rotating pages, adding watermarks, creating new PDFs, filling forms, encrypting and decrypting, extracting images, and running OCR on scanned PDFs to make them searchable.

**How it is organized.** The body of SKILL.md is titled "PDF Processing Guide" and covers essential operations with Python libraries and command-line tools. Two companion files handle the rest. REFERENCE.md holds advanced features, JavaScript libraries and detailed examples. FORMS.md is the file that Claude is told to read and follow when a PDF form must be filled out.

**Which Python libraries it uses.** The work is shared among three. pypdf handles basic operations (merging, splitting, metadata and rotation), pdfplumber extracts text and tables, and reportlab creates PDFs.

**Where it starts.** The quick start uses pypdf to open a file, count its pages and gather its text:

```python
from pypdf import PdfReader, PdfWriter

reader = PdfReader("document.pdf")
print(f"Pages: {len(reader.pages)}")

text = ""
for page in reader.pages:
    text += page.extract_text()
```

Here `len(reader.pages)` is the page count, and each call to `page.extract_text()` adds one page's text to the string.